MCP server deduplication arrived in Claude Code 2.1.84 on March 26, 2026. It applied to an MCP (Model Context Protocol) server that was configured in two places at once: locally, and through a claude.ai connector. Claude Code began treating such a pair as duplicates, and the local configuration was the one that won.